Between centrifuge runs, Ana has a few spare minutes at a time and rarely a free hour. She has abandoned two online courses because each sitting demanded a long block of attention.

AI Fluency for Scientists (beta), a course on Claude Academy for life scientists, suits a schedule like hers. Every lesson takes between 2 and 7 minutes, short enough to finish while a sample spins. Lesson 21, on finding out what a journal requires you to disclose about AI use, takes 3 minutes, for example.

The format is also practical. Most lessons are hands-on exercises done in Claude: Ana would type prompts into a chat and work with the answers. She should keep Claude open alongside the course when she sits down for a lesson.